# Mistakes that spoil the sandbox ping check

Self-hosted Claude Managed Agents on Kubernetes relies on the cluster's network plugin to enforce sandbox policies. A plugin such as kube-router in k3s lets pings slip past them, which gives sandbox code a way to send data to any address under every `egress.mode`. The check pings one sandbox pod from another:

```bash
kubectl -n cma get pods -l anthropic.com/role=sandbox -o wide
kubectl -n cma exec <first-pod-name> -c worker -- ping -c 2 -W 2 <second-pod-address>
```

**Skipping it because the mode is `closed`.** The bypass comes from the plugin, so no mode setting removes it.

**Choosing used pods.** Both pods must be running, and no session may have run a command in either. To get such a pair, start two sessions of an agent that has no tools and send a message to each. The first command above then shows their names and addresses.

**Treating any failure as success.** The one passing result is `100% packet loss`. After any other error, fix its cause and test again.

**Copying the fix unchanged.** When the ping is answered, these rules drop echo requests on a node:

```bash
iptables -w -t mangle -I PREROUTING 1 -i veth+ -p icmp --icmp-type echo-request -j DROP
ip6tables -w -t mangle -I PREROUTING 1 -i veth+ -p ipv6-icmp --icmpv6-type echo-request -j DROP
```

The `veth` part stands for the prefix of the pods' interfaces, as `ip link` reports it. Interfaces with a `master` call for that name in place of `veth+`. On k3s, for example, the option becomes `-i cni0`.

**Fixing one node, once.** Run both commands on each sandbox node, and configure the node to repeat them at every boot.

**Stopping before the retest.** Ping again after adding the rules, and confirm that the output now says `100% packet loss`.